The Zoom plugin's "Send Raw Audio" example for the Windows Video SDK explains virtual-mic audio that is too loud or too quiet as a problem of PCM amplitude being out of range. It says to normalize samples to the ±32767 range, and gives an amplitude of 16000 as 50% volume.

```cpp
const double amplitude = 16000;  // 50% volume
```